**Q: Orange label on the `claude-security --tui` map. High severity or something else?**

Check the letter in front of its number. On the map of the Claude Security plugin's full-screen view, orange has two meanings for labels. With a `C` number, an orange label is a confirmed candidate, a candidate being a possible flaw that verifier agents vote on. With an `F` number, the label is a finding, one the verifiers confirmed and the report lists, and its color gives the severity: red is critical, orange is high, yellow is medium and blue is low. So orange means high severity only on an `F` label.